During a practice interview, a student asks a classmate playing an immigration client, "Have you ever been arrested?" and the room goes quiet. The clinical professor wants materials that teach students how to raise such topics as well as which topics to raise. Claude for Law School Clinics, the legal-clinic plugin in Anthropic's claude-for-legal repository, includes this in the practice-area intake templates used by its `/client-intake` skill.

Every template contains the questions to ask, arranged in the order to ask them, along with notes on sensitive handling. The plugin's own example matches the professor's problem: when an immigration intake reaches criminal history, the interviewer should explain why the question is being asked. A student following `immigration.md` would therefore give the client the reason for the question. The housing, family and consumer templates have the same structure.